# Reading an endpoint object line by line

Organization webhooks (beta, Claude API, beta header `webhooks-2026-10-07`) send events about an organization to a registered URL. The Admin API manages these registrations under `/v1/organizations/webhooks` and describes each one as an endpoint object:

```json
{
  "id": "wep_011CZkZDf8HnUq2mTxRbVn4s",
  "url": "https://example.com/anthropic-webhooks",
  "name": "Bucket alerts",
  "description": "",
  "enabled_events": [
    "external_storage.failed",
    "external_storage.recovered"
  ],
  "state": "enabled",
  "disabled_reason": "",
  "created_at": "2026-10-20T19:00:00Z",
  "updated_at": "2026-10-20T19:00:00Z"
}
```

Only `enabled_events` is an array, and it holds strings that name event types. Every other field is a single string.

Three values are assigned by Anthropic: the `wep_`-prefixed `id`, the creation time in `created_at`, and the time of the most recent change in `updated_at`. The `name` and `description` fields are optional text that exists for your own bookkeeping.

The `state` field has two possible values, `enabled` and `disabled`. Its companion, `disabled_reason`, explains why Anthropic disabled the endpoint. In every other situation it is the empty string shown here, so an empty value doesn't prove that the endpoint is enabled. Read `state` for that.

One field is absent from this example. Each endpoint is created with a `signing_secret`, a value that begins with `whsec_` and is used to verify delivery signatures. Two responses contain it: the one that creates the endpoint and the one that replaces the secret. A later request to get or list endpoints doesn't return it, so it has to go into secure storage when it first appears.

An organization can hold up to 32 of these objects. The count ignores `state`, so a disabled endpoint takes up a place just as an enabled one does.